On a data-analysis platform, every customer's agent runs notebooks in its own pod. At startup a pod calls the back end with a customer name and receives the credential for that name. A reviewer points out that code in the pod could simply send someone else's name.

The reviewer is right. The credential here is an OAuth access token from Linked billing, a feature of the beta Claude Platform OAuth, and whoever holds it can bill that customer for Claude usage until it expires. The rule for agent sandboxes is to work out the customer from the sandbox's own identity, such as its pod identity. A value that the sandbox sends must never decide it.

The back end should therefore look up which customer the calling pod's identity belongs to, and send that pod the access token of that one customer only.